Half of Daniel's small engineering team writes Elixir in VS Code and the other half uses Neovim. As team lead, he is considering giving Claude Code Elixir support, and he wonders whether that would bring in some unfamiliar analysis engine unrelated to what editors commonly rely on.

The Elixir LS plugin for Claude Code is built on ElixirLS, which is the same language server used by popular editors like VS Code and Neovim. A language server is a background program that analyzes code in a given language on behalf of another tool. With the plugin enabled, ElixirLS powers the real-time compiler diagnostics, code navigation and language-aware analysis that Claude Code can access. To set it up, Daniel's developers need Elixir and Erlang installed, and can get ElixirLS through Homebrew, Nix or a source build.